**`incomplete_content` under automatic resuming**

`incomplete_content` holds the incomplete block when the Claude SDK hands back an unfinished turn. With automatic resuming of Resumable Messages (beta), that happens when the turn reaches your limit or has no resumption token: you get the turn as it is, and `content` can be empty. A failure is different. If one of the resuming requests fails, the call returns that request's error and no token, so start the turn again.